"Verify twice" and "be maximally thorough" are two instructions that dominated measured prompt cost in Claude-powered apps. Together they cost roughly twice as much as all other measured cost-adding patterns combined. Both work by triggering redundant actions, such as duplicate lookups and unneeded tool calls. A developer cutting prompt cost should audit for instructions that set off redundant actions first and trim words afterward.